**Troubleshooting: Claude Code numbers look too low in the Claude Enterprise Analytics API**

**Symptom.** Engineers in your Claude Enterprise organization use Claude Code, yet user activity from the Claude Enterprise Analytics API shows little or nothing.

**Check 1: Does the usage go through Amazon Bedrock?** The API returns no Claude Code activity for usage through Amazon Bedrock. Work done that way is absent from the results.

**Check 2: Does your organization use customer-managed encryption keys (CMEK)?** With CMEK, Anthropic protects your data by keeping some Claude Code and Cowork details out of usage analytics. The effects inside `claude_code_metrics.core_metrics` are:

| Field | Possible effect under CMEK |
| --- | --- |
| `lines_of_code` (lines added and removed) | Zero |
| `commit_count` | Zero |
| `pull_request_count` | Below the true number of pull requests |

A zero here does not show that a developer was idle. Do not use these fields to gauge how much the organization uses Claude Code.

**Check 3: Are skill counts the low figure?** Under CMEK, a skill launched by typing a slash command like `/skill-name` in Claude Code or Cowork goes uncounted. The gap affects skill usage and the Cowork skill counts in user activity. When Claude invokes a skill without a slash command, that use still registers, so a nonzero count can be incomplete.

**Related symptom: low connector counts.** CMEK can also depress `distinct_connectors_used_count` in user activity, plus each connector's `distinct_user_count` and `unclassified_call_count` in connector usage, whatever the date. Some other data-handling restrictions do the same. Your Anthropic account team can tell you whether one applies to your organization.